**Forum thread: "Added a tool, and my streaming loop no longer fits"**

**Post.** My TypeScript chatbot streams from `claude-opus-5-6` on the Claude API like this:

```typescript
const stream = client.messages.stream({
  model: "claude-opus-5-6",
  max_tokens: 64000,
  messages: [{ role: "user", content: "Write a story" }],
});
for await (const event of stream) {
  if (event.type === "content_block_delta" && event.delta.type === "text_delta") {
    process.stdout.write(event.delta.text);
  }
}
```

Now I have a `getWeather` tool made with `betaZodTool`. How do I keep streaming? My `@anthropic-ai/sdk` is pinned below 0.136.0.

**Accepted reply.** Your current code is correct for a plain request: you assign the stream, iterate it with `for await`, and sort events by `event.type`. For tools, use the beta tool runner and pass `stream: true`. A tool conversation spans several messages, so the runner adds a level. Its outer loop gives you one stream per iteration, and your existing loop becomes the inner one.

```typescript
const tool = { ...getWeather, eager_input_streaming: true };

const runner = client.beta.messages.toolRunner({
  model: "claude-opus-5-6",
  max_tokens: 64000,
  tools: [tool],
  messages: [
    { role: "user", content: "What's the weather in Paris and London?" },
  ],
  stream: true,
});

for await (const messageStream of runner) {
  for await (const event of messageStream) {
    if (event.type === "content_block_delta" && event.delta.type === "text_delta") {
      process.stdout.write(event.delta.text);
    }
  }
}
```

The first line depends on your pinned version. Before 0.136.0, `eager_input_streaming: true` is spread onto the tool that `betaZodTool` returns. On 0.136.0 or later, you can pass it directly among the `betaZodTool` options. The flag makes tool arguments stream as they are generated, where otherwise `input_json_delta` comes in one burst at the end.